**Oldest first or most recently updated first: sorting Claude Academy enrollments**

With no sorting parameters, an organization's Claude Academy enrollments arrive newest first by `created_at`. Reversing that to oldest first takes `order=asc` in place of the default `desc`. Putting the most recently updated records on top takes `order_by=updated_at` in place of the default `created_at`. Ties on a timestamp fall back to `id`. These query parameters belong to the Claude API's beta List Academy Enrollments endpoint, which Claude Enterprise organizations can use unless HIPAA readiness is enabled. Claude Platform (Claude Console) organizations have no access.

```
GET /v1/organizations/academy/enrollments?order=asc
GET /v1/organizations/academy/enrollments?order_by=updated_at
```